**Q: An older video told me to star my Claude project and pick something from the "Use style" menu. Are those steps still right?**

Both steps are out of date. The "Use style" menu in Claude, which is where the "selected style" in older walkthroughs came from, has been deprecated. Skills now do that job.

The project page has changed as well: you now pin a project instead of starring it.

If your goal is a consistent tone inside one project, project instructions can also handle that. Click "Add" or "+" next to "Instructions," describe the tone and style you want, and click "Save instructions." Those instructions apply to every chat in the project and work alongside your user preferences.